**If I make a teammate an editor on my Claude Docs doc, can they rename it or get rid of it?**

They can't. Renaming and deleting belong to the owner alone, meaning the person who created the doc. When you share in Claude Docs, you pick one of three access levels. Viewers can read the doc. Commenters can read it and comment on it. Editors can read, edit, and comment. So your teammate can rewrite paragraphs and leave notes as an Editor, but the doc's name and its deletion stay in your hands. If you only want feedback, Commenter access covers that.